A teacher who wants Claude to use the same rubric or the same report-card format on each request can capture it once in a customized form that, according to Anthropic, Claude follows every time. Lesson planning and differentiation need no such setup, since Claude for Teachers already includes them. Both the built-in and the teacher-made versions are called Skills.